**When Claude mishears spoken input**

If spoken words are not being picked up properly, the surroundings, the device settings, and the delivery are each worth checking. A reasonably quiet spot helps, and where that is not possible, push-to-talk mode lets the speaker hold a button while talking and release it when done. The device must also grant Claude permission to use the microphone. Clear speech at an ordinary speed is the remaining fix. These are the steps for recognition problems in Claude voice mode, the beta spoken-conversation feature.